Lucía works across two repositories on her laptop, one for an API and one for its web client. Her helper script records the folder where each Claude Code conversation began and changes back into it before sending a follow-up, because she assumes the conversation can only be found from there.

That bookkeeping is unnecessary when she resumes by session ID. In non-interactive mode (`claude -p`), the command that starts a session and the command that resumes it with `--resume` can run from different directories. Claude Code finds the session by its ID in any project on the same machine.

```bash
cd ~/api
session_id=$(claude -p "Start a review" --output-format json | jq -r '.session_id')
cd ~/web-client
claude -p "Continue that review" --resume "$session_id"
```

The lookup covers projects on this machine, so both commands belong on her laptop.